**Can a second model pick up where Claude declined, or is resuming limited to length cutoffs?**

Resumable Messages (beta, header `resumption-2026-10-08`) covers refusals too: another model can take over a refused turn as a fallback. The signal is in `stop_details.resumption`, the field that reports whether a turn can be resumed. When `stop_reason` is `refusal`, its type can be `available_on_other_model`, alongside the two other known types, `available` and `unavailable`.

Two precautions apply. Don't run any tool calls contained in the refused response. Also, don't treat `available_on_other_model` as if it were `available`: an ordinary resume depends on the `available` type specifically, and new types can be added during the beta or later. The handover itself follows the feature's rules for refusals and fallback.